# Pairing session: one run of the Security posture loop

Two engineers are writing the pager that reads Security posture activities from the Claude Compliance API Activity Feed at `https://api.anthropic.com/v1/compliance/activities`.

**Tomas:** My query has four parts.

```text
query = activity_types[]=org_security_control_attestation_updated
      & created_at.gte={now - 4 hours}
      & order=asc
      & limit=5000
```

`created_at.gte` is the earliest creation time that I want, and `order=asc` puts the oldest first. I rebuild the string before every page so that "now" is fresh.

**Ines:** Build it once. Work out `created_at.gte` when the run starts, in UTC and URL-encoded, and send identical filters and `order` on each page. In curl, `-G` with one `--data-urlencode` per parameter handles the encoding.

**Tomas:** Then what differs between pages?

**Ines:** Just the cursor. The first call is `GET /v1/compliance/activities?{query}` with none. Keep each item in `page.data` whose `id` is missing from `stored_ids`, and add the `id` there. If `page.has_more` is false, you are done. If not, take `page.last_id` as the cursor and call `GET /v1/compliance/activities?{query}&after_id={cursor}`. Because the order is ascending, that page holds newer activities.

**Tomas:** Say page three fails. Do I save the cursor and resume there next time?

**Ines:** No. Apply the Compliance API's error-handling retries, and if the request fails after those, end the run. The next run starts with a null cursor and reads its whole window again. Whatever pages one and two delivered is skipped by the `stored_ids` check.

**Tomas:** So the failure path is retry, then exit.

**Ines:** Yes, with no resume logic.